Management at a construction firm wants a complete inventory of how Claude is set up across Slack, and the developer's first draft returns suspiciously few rows. It reads one page from one workspace.

A full audit with the Claude Tag API (beta, Claude Enterprise organizations only) begins with these steps:

1. Call List Slack Workspaces with `include_inherited` set to `true`.
2. For each workspace, call List Slack Channels with the same flag.
3. If the organization connected a Slack Enterprise Grid, also list the channels stored under the Grid's ID.

Every page of each list must be read. The flag makes the results show the settings that apply, including inherited values. The lists hold only channels that are set up; any other channel stores no settings and follows its workspace. Grid workspaces that aren't set up need a check in claude.ai.